Two separate jobs annotate a podcast-ad marketplace's sales agent. One records the current campaign, the other records who is on call. Each reads all the labels and writes them all back, and sometimes one undoes the other's change.

Claude Managed Agents (beta) makes the full rewrite unnecessary. An agent's `metadata` is merged at the key level: keys in the update are added or updated, and keys left out are preserved. Each job can send only its own key. Because omission never removes a key, deleting one requires setting its value to `null`, which is `None` in Python:

```python
client.beta.agents.update(
    agent.id,
    metadata={"campaign": "spring", "old_campaign": None},
)
```

This call sets `campaign`, deletes `old_campaign` and leaves the on-call key untouched. If two concurrent updates without `version` set the same key, the later value is kept.